`find-discussions` is a command in the partner-built Slack plugin, kept in Anthropic's knowledge-work-plugins GitHub repository at `partner-built/slack/commands/find-discussions.md`. It finds discussions about a specific topic across Slack channels. The topic is provided in `$ARGUMENTS`, and the command's numbered steps then tell Claude how to search for it and report back. The file's front matter states the purpose in one line:

```
---
description: Find discussions about a specific topic across Slack channels
---
```